The CKEditor plugin for Claude is not limited to the free (GPL) edition of CKEditor 5, the rich-text editor that it helps install, configure and integrate in JavaScript projects. It also supports CKEditor's premium features. Collaborative editing, track changes and AI writing assistance are included in that premium support.